Paying well, paying on time and staying are the three marks of a customer worth having, and revenue by itself captures only the first. To count all three, total revenue is multiplied by tenure in years and then discounted for slow payment:

```
value = total revenue x tenure in years, discounted for slow payment
```

This is the ranking measure in the Ideal Customer Profile method of the lead-finder skill, from Anthropic's Small Business plugin.